**Pointed `ANTHROPIC_BASE_URL` at our gateway, and now every turn on our self-hosted Claude Managed Agents server fails. The gateway complains about some fallback field. Fix?**

Turn model fallback off. With the default `anthropic` provider, `ANTHROPIC_BASE_URL` can name a gateway that accepts the same requests as the Claude API, but such a gateway might reject the server-side fallback field or header. When that rejection is the reason all turns fail, set `inference.model_fallback` to `false` in the server's settings file:

```yaml
inference:
  model_fallback: false
```

Restart your servers after changing the settings. This fix addresses failures caused by the fallback field or header, so confirm that this is what your gateway is rejecting.